A choir member removes a sheet-music library from her claude.ai account settings at lunchtime. That afternoon the library's server still lists her as linked, and the developer wonders whether a message got lost.

Nothing was lost. With Sign in with Claude, in beta, a user can unlink an app under **Settings > Account**, in **External apps you signed in to with Claude**, and Anthropic doesn't notify the app. What changes is her tokens: the refresh token stops working at once, the access token within a few minutes, and the ID token stays valid until it expires, 10 minutes after issue.

The library finds out when its refresh for her fails with `invalid_grant`. It should then treat her as signed out and offer a new sign-in with offline access. The server shouldn't record the reason as "unlinked", since an expired or replaced refresh token produces the same error.